# Test plan: an ownership guard for automated plugin deletes

The Python function under test deletes a plugin through the Claude Enterprise Plugins API only when the pipeline can show that it created the plugin and all of its versions. Deletion is irreversible, so most cases assert that nothing is deleted.

```python
PIPELINE_KEYS = {"apikey_01Nq9vN6rT2zH7uW4bX5mR8s"}

def made_by_pipeline(created_by):
    return (
        created_by is not None
        and created_by.type == "api_actor"
        and created_by.api_key_id in PIPELINE_KEYS
    )

def guarded_delete(client, plugin_id):
    plugin = client.organization.plugins.retrieve(plugin_id)
    if not made_by_pipeline(plugin.created_by):
        return None
    # Iteration fetches more pages as needed.
    for version in client.organization.plugins.versions.list(plugin_id, limit=50):
        if not made_by_pipeline(version.created_by):
            return None
    return client.organization.plugins.delete(plugin_id).plugin_id
```

| Case | Expected result |
| --- | --- |
| The plugin's `created_by` is `null` | No delete, because `null` proves nothing about the creator. |
| The plugin's creator is an `api_actor` with a key outside the pipeline | No delete. |
| A member or an administrator added the plugin in claude.ai | No delete, because the inventory includes such plugins and a delete removes them permanently. |
| The plugin passes, but someone else uploaded a version on the second page | No delete, because that version would be destroyed too. |
| One version's `created_by` is `null` | No delete. |
| Everything passes and the marketplace is `manual` | The response has type `plugin_deleted`, with the same ID in `plugin_id` and `id`. |
| Everything passes but the marketplace is synchronized from Git | The API returns `400`, and the plugin must be removed from the repository, or the marketplace removed in claude.ai. |

The two reads require the `read:plugins` scope, and the delete requires `write:plugins`.